**Hey all, I'm mapping console tasks to IAM actions for our key setup on Claude Platform on AWS. Is there one "manage keys" action, or several?**

Several. For customer-managed encryption keys (CMEK), the IAM principal you sign in to the Claude Console with needs a separate action per task:

- Signing in: `aws-external-anthropic:AssumeConsole`
- Adding a key: `aws-external-anthropic:RegisterKey`
- Viewing keys: both `aws-external-anthropic:ListKeys` and `aws-external-anthropic:GetKey`
- Attaching a key: either `aws-external-anthropic:UpdateWorkspace` or `aws-external-anthropic:CreateWorkspace`

Adding and attaching are different tasks, so `RegisterKey` doesn't cover the attach. Attaching also needs AWS KMS permissions on the key itself: `kms:DescribeKey`, `kms:Encrypt` and `kms:Decrypt`.